A frontend developer keeps realizing what he wants only after a feature is fully built. He then asks the agent for a small change, and large parts of the code have to be redone.

The author of "A field guide to Claude Fable 5" calls these criteria unknown knowns: things a person only knows to define on seeing them. In areas with many of them, the author asks Claude to brainstorm and prototype together, so that they get identified and put into words early.

The reason is cost. Finding them during implementation can be relatively expensive, because small changes in a feature or spec can cause drastically different implementations in code, and it can be harder for the agent to revert previous changes. The developer could, for example, look at how a new button appears in a frame before any backend route or extra frontend state exists.